**How Claude Code decides the Mantle URL**

The AWS region normally determines where Claude Code sends traffic for Mantle, an Amazon Bedrock endpoint that uses the native Anthropic API shape. Claude Code resolves the region by the same order of precedence as for Amazon Bedrock, then builds the endpoint URL from it. When requests need to go somewhere else, such as a gateway or a custom endpoint, the constructed URL can be replaced by setting the environment variable `ANTHROPIC_BEDROCK_MANTLE_BASE_URL`.